The model lifecycle schedule on Claude Platform on AWS is the first-party Claude API's schedule. Deprecation and retirement dates published on Anthropic's Model deprecations page apply to it, including for the deprecated Claude Opus 4.5 (`claude-opus-4-5`). Launches line up as well: a new model typically becomes available on Claude Platform on AWS on the same day as on the first-party API, though "typically" is not a guarantee.